**How an oncall handoff report is written**

The `oncall-handoff` skill is part of the claude-tag-oncall plugin in the GitHub repository anthropics/claude-tag-plugins, a set of oncall skills for @Claude Tag in Slack. The skill produces the report that passes a rotation from the outgoing engineer to the incoming one, and its report template sets the prose standard in two layers.

The base layer is the part of the skill titled "How to write it — simple, for a reader with no context". Every part of the report follows it. It asks for plain short sentences, users mentioned before metrics, metrics glossed, acronyms expanded, and diagrams and charts posted as their own messages with captions. The template's writing rules are format checks applied on top of that base.

One such check is "Quantify". A qualitative word gives way to the figure and the window of time it covers, with a link to where the figure came from. An incident's impact line has this shape built in: a number and unit over a window, followed by a percentage of a stated whole.

A second check concerns grammar. Sentences take the system and the customer as their subjects, and the oncall engineer is not the subject.

Humor has a narrow allowance. The template permits one dry aside, and only where the numbers have already earned it; the full rule is in step 4 of the skill. The TL;DR, the two-sentence summary near the top, carries the instruction "No jokes here."

A team can replace this template: where its playbook, runbook, imported custom-instructions doc, oncall memory or a person in the channel defines a different one, the team's version is used.